**My understanding is that Team and Enterprise customers were first in line when Claude Science moved into Claude. Right?**

That has the order reversed. According to Anthropic's December 2, 2026 changelog entry, the move of Claude Science (beta) into Claude on the web and desktop app was rolling out to Pro, Max, and Ultra plans first. Team and Enterprise plans were to follow afterward. As of that announcement, a Pro, Max, or Ultra subscriber was in the initial group, while organizations on Team or Enterprise were still waiting for their turn in the rollout.